**I'm wiring Anthropic's `batch_moderate_messages` helper into my app. What goes in, and what comes out?**

This Python function for batch content moderation takes two arguments. The first, `messages`, holds the texts to evaluate, and the second, `unsafe_categories`, holds the category names to check them against.

```python
response_obj = batch_moderate_messages(user_comments, unsafe_categories)
```

Inside, both inputs are formatted into one string called `assessment_prompt`. That prompt is sent to `claude-haiku-4-5-20251001` through a single `client.messages.create` call covering the entire batch. The function then parses Claude's JSON reply with `json.loads` and returns the resulting assessment, whose `"violations"` key lists the messages that contain violations. Batching of this kind is intended for cases where real-time moderation isn't necessary.